**Sales Analytics Agent: what the plugin is and what it contains**

Sales Analytics Agent is a plugin on the Claude marketplace for people getting ready for a Salesforce pipeline review. According to its listing, it answers three questions before the review: which deals are open, what has changed, and which deal should be discussed first.

The plugin needs pipeline data to answer them, and the listing gives four ways to supply it. Two are connections, one through the Salesforce server that ships with the plugin and one through the CLI (command-line interface). The other two are trying a sample and using a redacted CSV, a comma-separated file with some details removed.

The review itself is guided by a skill named `salesforce-ask`. Its description begins "Guide Salesforce pipeline reviews" and then names the situations it is meant for. Setup is one of them, covering Salesforce MCP (Model Context Protocol) or CLI setup. The rest of the list is exports, deals, demos, slippage, bookings, renewals, win rates and activity. A user connecting to Salesforce and a user asking about renewals therefore rely on the same skill.

Three more entries appear beside the skill under "What's included." `PostToolUse` runs after a tool call, and `SessionEnd` runs when a session ends. The third, `UserPromptExpansion`, is listed by name with no accompanying description.